You change a value in Claude Code's `settings.json` and nothing seems to happen. Before assuming a bug, look for another file that sets the same key with higher precedence. A value in `settings.json` does override the one in `~/.claude/settings.json`, but it loses to the local file, which overrides both. The place to check for the duplicate key is `settings.local.json`.